### Confirmation first, result second

Two events in sequence answer an approved custom tool call in Claude Managed Agents when approval was required. A Python client begins by reporting the decision, where `event` is the `agent.custom_tool_use` event:

```python
{"type": "user.tool_confirmation", "tool_use_id": event.id, "result": "allow"}
```

It then runs the tool and sends the output as `user.custom_tool_result`. If the approver refuses, `"result"` is `"deny"`, the tool is not run and no result event follows. This confirm-then-run sequence belongs to calls whose `evaluated_permission` is `"ask"`.